**Okta insists on the exact return address**

Yasmin manages Okta for a chain of veterinary clinics. Logins to the LLM gateway fail on the way back to the desktop app, because the app returns on a different local port each time and Okta requires an exact port match.

In Claude Desktop on third-party (3P), `redirectPort` in the `inferenceGatewayOidc` object fixes the loopback port for the sign-in redirect. Unset, the app uses a free port each time, which suits Entra ID because it accepts any loopback port. For Okta, Yasmin picks a port, for example `redirectPort: 53682`, and registers `http://127.0.0.1:53682/callback` there.

She sets `redirectHost` to `localhost` instead of `127.0.0.1` only if the registered redirect URI specifies it, and then registers `http://localhost:<port>/callback`. `inferenceGatewayOidc` is deprecated in favor of `inferenceIdpOidc`, though it keeps working with no end date set.